**Hey, inherited a repo whose requests send `computer-use-2025-01-24`. What is that for, and which models could the author have been targeting?**

That's the beta header for `computer_20250124`, an earlier version of the Claude computer use tool that is available in beta. Five models pair with it: Claude Haiku 4.5, Claude Sonnet 4.5, Claude Sonnet 4, Claude Opus 4.1, and Claude Opus 4. Check which one the code names, because four of them (Sonnet 4.5, Sonnet 4, Opus 4.1, and Opus 4) are retired on Anthropic-operated platforms, and Haiku 4.5 is the one outside that group. If the repo calls Claude through a partner-operated platform, the dates can differ, since those platforms set their own retirement schedules.